A script with more than 15 seconds of speech will not fit in one Seedance 2.0 clip and has to be broken up. Halving the word count gives the running time, and dividing that by 15 gives the number of pieces, rounding up both times:

```
total_seconds = ceil(total_words / 2)
segment_count = ceil(total_seconds / 15)
```

Cuts fall between sentences or beats and never inside a sentence, and each piece is then timed separately for the tightest fit to its own words. This is the splitting method that the QuickDesign skill gives Claude in `script-and-duration.md`.